The Morningstar plugin for Claude includes five skills, each aimed at a different task. They are datapoint-finder, which finds official Morningstar datapoint names; fund-comparison, which compares exactly 2 funds or ETFs; fund-screener, which screens funds or ETFs; fund-summarizer, which summarizes a fund or ETF; and medalist-rating-analyzer, which analyzes a fund's Morningstar Medalist Rating.